**`reconnectMcpServer()` and `ClaudeSDKClient.reconnect_mcp_server()`**

These are the Agent SDK calls for reconnecting an MCP (Model Context Protocol) server: `reconnectMcpServer()` in TypeScript and `ClaudeSDKClient.reconnect_mcp_server()` in Python. Call the one for your language when the application gets `MCP server "<name>" connection timed out. Your computer went to sleep or its clock changed while connecting.` Keep the computer awake until the attempt finishes; if the server connects, nothing else needs fixing.